**I'm deciding whether the Java MCP weather example is worth building. What can it actually tell me once it's running?**

The Spring AI-based Java Model Context Protocol (MCP) weather server offers two tools, meaning functions that an LLM can call with user approval.

`getWeatherForecastByLocation` takes a latitude and a longitude. It returns the temperature and its unit, the wind speed and direction, and a detailed forecast description.

`getAlerts` takes a two-letter US state code such as CA or NY. It returns active alerts, including the event type, affected area, severity, description and safety instructions.

Both are `@Tool` methods of the `WeatherService` class, which queries the National Weather Service API.